Up to half of a weekly usage limit can go to Anthropic's Fable models at no added cost for someone on Claude Max, Claude Ultra, a premium Team seat, or a premium seat on a legacy seat-based Enterprise plan. There is a tradeoff: this work draws on the regular weekly limits and depletes them more quickly than work with other Claude models. These terms apply to Claude Fable 5.2, Claude Fable 5.1, and Claude Fable 5, each of which is included as standard on those plans and seats.